# Video to Text: A Transcription Plugin in the Claude Marketplace

Video to Text is a plugin made by Pagespool and listed in the Claude marketplace at claude.com/marketplace/plugins/video-to-text. Its purpose is transcription, the turning of spoken words in a recording into written text. The listing describes the result as "a clean, readable transcript with times and speakers." The user can receive that transcript in the chat or as a file.

## What the plugin contains

Under the heading "What's included," the listing names two components. The first is called "Pagespool for Video Transcription," and it connects to api.pagespool.com. The second is named video-to-text, written in lowercase with hyphens. The names are close enough to confuse: Video to Text, with capitals and spaces, is the plugin as a whole, while video-to-text is one of the two parts inside it.

## Who made it and what the tier means

The listing shows both a maker and a developer tier for the plugin. The maker is Pagespool, and the developer tier is "Verified." The listing explains the tier in one sentence: "Verified plugins come from developers whose identity Anthropic has verified." That definition concerns the identity of the developer. Two organizations therefore appear on the page in different roles. Pagespool made Video to Text, and Anthropic verified the identity of the developer that the plugin comes from.